A finance director at a furniture retailer has started asking Claude about quarterly results and wants the answers to rest on the company's own agreed figures and definitions. She looks for something she can add to Claude that carries that business knowledge. One option is Jedify, a plugin listed in the Claude marketplace at claude.com/marketplace/plugins/jedify, where the page offers an "Add to Claude" link. The listing describes Jedify as "Governed, live business context for you and your agents." The stated purpose is that users and their AI agents reason and act on the organization's trusted data, definitions and knowledge. For the director, the relevant point is that the description covers both people and agents, and names definitions alongside data. These are the claims of Jedify's listing.